About 30 minutes is the expected resolution window after reverting a filter or config change behind skipped CI tests. An executed-test count still unrecovered at that point means the hypothesis was wrong, so the investigation returns to its first checks, now with the skip-set ruled in instead of out. Paging applies, per `ONCALL.md`, to failures that are broad and block merges, while one flaky test earns only a ping to its owning team in business hours. These rules form the Escalation section of the fictional test-failures example in Anthropic's On-Call Kit.